**`org_sso_group_role_mappings_updated`**

`org_sso_group_role_mappings_updated` is a Claude Compliance API activity type that records an update to the organization's single sign-on (SSO) group role mappings. The object has only the common fields: `type`, `actor`, `id`, `created_at`, `organization_id` and `organization_uuid`. The mappings themselves are not part of it. This request lists activities of that type:

```
GET /v1/compliance/activities?activity_types[]=org_sso_group_role_mappings_updated
```